"Adds no cost" is a label for some latency changes on the Claude API, and it refers to dollars only. It means that the change puts no extra money on the bill. The label makes no claim about the model's answers, which can still shift after the change. Caching, streaming and limits all fall under this caution, because every workload differs. Until the project's eval (its quality test set) shows that quality held, a change that adds no cost is not established as free, safe or unable to alter answers.